# Questions and Answers: Prompt Caching as a Cost Lever on the Claude API

**Which cost lever should an agent developer reach for first?**
Prompt caching. It is applied before any other lever on a Claude API workload, and it is left on permanently rather than treated as a temporary experiment.

**Why does it matter so much for agents?**
An agentic task sends the whole conversation again on each turn, including the system prompt, the tool definitions and every prior turn. By the end of a 40-turn task, the opening turn has gone over the wire 40 times. That repeated content is what caching acts on.

**Does caching make the requests smaller?**
No. The conversation is still resent in full. Caching alters the billing: whatever is already cached is charged at the model's cache-read rate instead of the base input rate.

**How cheap is a cache read?**
It is a small fraction of base input, and the exact fraction depends on the model. No single number is correct for every model, so check the Pricing page for the one being called.

**Can I scatter `cache_control` markers around and see what happens?**
Improvised markers are the wrong approach. A `cache_control` marker sets a breakpoint, and placement is a design task with four parts:

1. Respect the prefix-match invariant: the cacheable part is the prefix that is shared and byte-stable across requests.
2. Classify each input by how stable it is.
3. Use an established breakpoint pattern. For agent loops, a robust shape is one explicit breakpoint on the static prefix plus top-level automatic caching for the tail.
4. Avoid known anti-patterns, such as dynamic content placed above a breakpoint.